An architect at an elevator-maintenance firm is drawing up a list of approved ways for engineers to reach Claude through Google Cloud. The draft has every language the company uses, plus a line for Anthropic's `ant` command-line tool, which one engineer requested.

Most of the list stands. The Anthropic client SDK supports Claude Models on Google Cloud (Google managed) in eight languages: Python, TypeScript, C#, Go, Java, PHP, Ruby and Rust. Each needs the package that provides its client, which is `AnthropicVertex` in Python and TypeScript and has its own name in the other languages. Plain cURL requests work as well.

The `ant` line has to be struck, since the `ant` CLI doesn't support Claude Models on Google Cloud (Google managed). The engineer who prefers the terminal can use cURL with a token from `gcloud auth print-access-token`, after `gcloud auth login` or `gcloud init`.